**A coworker sent me a `vscode://anthropic.claude-code/install-plugin` link. I'm hesitant to click, since I assume it installs the thing immediately. Does it?**

It doesn't. Opening that link from the Claude Code VS Code extension does three things. It launches VS Code, or focuses it if it's already running. It opens the Claude Code chat panel. Then it opens the plugins dialog on that plugin's scope choice.

At that point the decision is yours: nothing installs until you pick a scope. One extra step can come first. If the plugin's marketplace isn't configured in your Claude Code yet, the dialog asks you to add the marketplace before you reach the scope choice.